An office automation product uses Claude to enter invoices into an old desktop program. To save context, the developer wants some of the desktop control tools visible from the start and the others hidden until needed.

The Claude API does not allow that split within a toolset, an entry that groups several member tools. The computer use toolset (`computer_toolset_20260801`) and the browser use toolset (`browser_toolset_20260801`) each defer and expand as one unit. The `defer_loading` flag, which holds tools out of context until the tool search tool finds them, is set per member in the entry's `configs` object. It has to resolve to the same value on every enabled member.

That leaves two choices: all enabled members deferred, or none. If they are deferred and Claude discovers the toolset through search, every enabled member loads at once. Tool search is available on Claude 4.5 and later models.